A security-operations vendor moves part of its Claude traffic to Amazon Bedrock. The requests still include each customer's user profile ID, the identifier that marks whose traffic it is, but an approved customer's program has no effect on them.

On Amazon Bedrock and on Claude Models on Google Cloud (Google managed), sending the ID isn't enough. The platform also has to link its AWS accounts or Google Cloud projects. Without that link, Anthropic can't match the IDs on those requests to the platform's user profiles, so programs that apply to a profile don't take effect there.

The vendor links each AWS account that sends user profile IDs, generally starting under **Linked accounts** in Anthropic's Verification Portal. It can't undo the link itself, so if the account already has access of its own, it asks its Anthropic account team first.